While tidying a shared Claude Code configuration, a platform engineer named Aisha finds `defaultMode` and `deny` sitting loose at the top level of the JSON. She wants to know which keys belong together before she rewrites the file.

Both belong inside the `permissions` object, which is the parent of every `permissions.*` key in Claude Code settings. Its keys include the three rule arrays `allow`, `ask` and `deny`; the directory keys `additionalDirectories`, `blockReadsOutsideWorkingDirectories` and `blockWritesOutsideWorkingDirectories`; and `defaultMode`, `denyInsteadOfPrompting`, `disableBypassPermissionsMode` and `disableAutoMode`. The last of these is also valid as a top-level key.

Aisha moves the two stray keys under their parent:

```json
{
  "permissions": {
    "deny": ["Read(./.env)"],
    "defaultMode": "acceptEdits"
  }
}
```